Suppose you are reviewing costs in the Claude Console at `platform.claude.com` and need the figures for an organization that belongs to a second AWS account. On Claude Platform on AWS, you end the current session and authenticate again from the AWS Console, this time using the IAM role for that second account. The detour is required because the Claude Console offers no organization switching for Claude Platform on AWS.